**`client_max_body_size` and `express.json()` in front of Inference hooks**

`client_max_body_size` in nginx defaults to 1 MB, and `express.json()` in Express defaults to 100 kB. Both defaults sit far below the 64 MiB that the Inference hooks protocol allows for one request body. Inference hooks, available to Claude Enterprise organizations only, post untruncated transcripts to your AI security server, the HTTPS service that returns allow or deny verdicts. A lengthy conversation carrying large attachments can pass either default, and Anthropic records the resulting rejection as a webhook failure.